`active_seconds` is the time figure in the Claude Managed Agents `session.usage` event, and runtime cost is priced on it. A session can have several threads working concurrently, and the field does not multiply time by the number of busy threads. Wherever their activity overlaps, the shared stretch is counted a single time. Anyone checking the runtime portion of a session's cost should start from this number.